A Claude prompt cache entry, the stored prefix that later requests reuse, becomes available only after the first response starts. This matters for parallel work on the Claude API. Requests launched at the same moment as the first one find no entry yet and forgo cache hits. To get hits, send a single request, wait for its response, and then send the rest.